A budgeting product for small businesses needs an agent that handles Excel workbooks and also follows the company's own forecasting method, which the team has already uploaded. The developer wants both in place from the moment the agent exists.

Claude Managed Agents (beta) attaches skills, reusable packages of expertise, at agent creation. With the Python SDK, pass a `skills` list to `client.beta.agents.create`:

```python
import anthropic

client = anthropic.Anthropic()

agent = client.beta.agents.create(
    name="Financial Analyst",
    model="claude-opus-5-6",
    system="You are a financial analysis agent.",
    skills=[
        {"type": "anthropic", "skill_id": "xlsx"},
        {
            "type": "custom",
            "skill_id": "skill_01AbCdEfGhIjKlMnOpQrStUv",
            "version": "latest",
        },
    ],
)
```

The first entry is Anthropic's pre-built Excel skill, named by its short ID, and with no `version` it defaults to `latest`. The second is the custom forecasting skill, where the developer substitutes the `skill_*` ID returned at creation. The agent runs on `claude-opus-5-6`.